**Q: My stream consumer crashed and missed the `session.usage` event. Are the session's totals gone? (Claude Managed Agents)**

A: No. The cumulative totals in `session.usage` also live on the session object itself, in its `usage` field. The event and the field are two routes to the same session-level numbers, such as token totals, `list_cost` and `active_seconds`, so reading the session object recovers what you missed.

The event is also recoverable, since `session.usage` appears in the events list at `GET /v1/sessions/{id}/events` as well as on the live stream. Be sure to read `usage` from the session and not from a thread. Each thread has a `usage` of its own, and per-thread costs do not sum to the session total.